To keep payloads tidy, a ferry operator's booking bot deletes its oldest turns, and it rebuilds each saved reply with the text placed first. The bot's own code assembles every Claude API request, and an upgrade to Claude Fable 5.2 is planned.

Both habits collide with the prefix check on Claude Fable 5.2 and Claude Mythos 5.2, which returns a 400 error if content before a thinking block has changed since the model produced it. To be unaffected, the code needs to:

- Leave `system` and `tools` identical from the first turn to the last.
- Only append to `messages`, never changing, reordering, or removing an earlier entry.
- Return each assistant turn precisely as the API delivered it, with all blocks present in their original order.

The deletion breaks the second rule and the rebuild breaks the third.